The Zoom Video SDK has no native breakout rooms. Instead of the breakout room feature that lets a host split meeting participants into smaller groups, it uses a concept called "Subsessions", which requires manual session management. The Breakout Rooms reference of the Zoom plugin for Claude, found in Anthropic's knowledge-work-plugins repository, flags this as important and lists the Video SDK's support level as "Different" rather than Full or Limited.